To capture what Claude Code sends to the API, set the `OTEL_LOG_RAW_API_BODIES` environment variable. The value `1` selects inline mode, which places the request body in the event. The value `file:<dir>` selects file mode, where the event points to a file in that directory. With either value, request attempts are logged with their `model` and `query_source` as the OpenTelemetry event `claude_code.api_request_body`, whose `event.name` is `"api_request_body"`.

```bash
export OTEL_LOG_RAW_API_BODIES=file:/tmp/claude-bodies   # file mode
```